Drift between a security control and its attestation ends that attestation automatically in Security posture. If someone saved an attestation while the control had one check result or value, and the control now has another, the two no longer agree. Reaching the end date held in `review_date` is a different matter and is not what this event reports. In the Compliance API Activity Feed, the automatic ending appears as an attestation activity whose `action` is `lapsed`.